A question about a PDF travels in the same user message as the PDF when Claude is called from C#. Two blocks are needed: the document, built as a `DocumentBlockParam` whose source is a `Base64PdfSource` holding the base64 string, and the question, built as a `TextBlockParam`. Both go into a single `List<ContentBlockParam>`, which becomes the message's `Content`.

```csharp
var message = new UserMessageParam {
    Content = new List<ContentBlockParam> {
        new DocumentBlockParam { Source = new Base64PdfSource { Data = base64String } },
        new TextBlockParam { Text = "What does this report recommend?" },
    },
};
```